# Worked example: from one March reconciliation to a shared weekly skill

Priya, a finance analyst, has just used Claude Cowork to reconcile March headcount across the Workday roster, the FY26 plan, and payroll. The draft lists the breaks, meaning the differences among those records, as counts.

She wants a number that leadership will respond to, so she asks, "Show the loaded-cost impact of each break." To spend her time only on items that changed, she adds "compare to last month's recon and highlight new breaks."

Next she spends a few minutes telling Claude her own rules: the break categories her team uses and its loaded-cost assumptions. She saves the work as a skill, a reusable version of the task that runs with her standards from then on:

```text
Make what we've done in this task so far into a skill called /headcount-recon.
```

Priya reviews the skill and checks that it is saved, since saving it falls to her if Claude hasn't already done so. Then she automates it:

```text
Set up a scheduled task for every Monday at 9am: if a new Workday export is in FY26-Close/Headcount, run /headcount-recon on that export, the FY26 plan, and the payroll register, and write the by-cost-center recon there.
```

The folder lives on her laptop, so she leaves the machine on and awake with the Claude desktop app open for the scheduled run.

Finally, she shares `/headcount-recon` with HR, FP&A (financial planning and analysis), and Accounting. The skill holds her cost-center map, break categories, and loaded-cost assumptions, so the three teams count a head the same way.